**Worked example: adding a remote MCP server with MCP Connections - Automations.app**

Consider a developer who wants an agent to read from an external MCP (Model Context Protocol) server. She finds MCP Connections - Automations.app in the Claude marketplace. The listing names Automations.app as the maker and shows the Verified developer tier, which applies to plugins from developers whose identity Anthropic has verified. The plugin holds 12 MCP connection skills for remote servers, OAuth, API keys, tool discovery, scoped agent access, safe gateway mapping, troubleshooting and revocation. Three of them fit her task.

1. **Settling on authentication.** The server's documentation describes how clients authenticate, so she turns to `mcp-auth-method-selection`. This skill chooses or reviews a documented external MCP authentication mechanism without exposing secrets. The mechanisms it covers include OAuth, custom header API keys, bearer tokens and truly public tools.

2. **Checking the tools before approval.** She has not yet approved access for the agent. `mcp-read-only-tool-review` is meant for this moment: ahead of approving narrowly scoped access, it reviews MCP tools for actual read-only behavior, downstream effects, sensitive results and account isolation.

3. **Diagnosing a failure.** Suppose one of the approved reads then fails. `mcp-error-and-rate-limit-triage` handles failed MCP connections and approved reads. It works from sanitized HTTP/JSON-RPC evidence and considers protocol version, scopes, timeout, quota and bounded retry design.

The order of the three steps is this developer's own choice, apart from the tool review, which the listing places before access is approved.